**What is always available in the MCP Inspector tab bar**

Most tabs in the MCP Inspector web client come and go according to the server that is connected, yet two jobs are possible with any server. Reading the JSON-RPC traffic, meaning requests, responses and notifications, happens in the Protocol tab. Managing the list of servers, from adding, editing or importing an entry to connecting it or opening its settings, happens in the Servers tab. Neither of these is conditional on a capability or a transport.